**Troubleshooting: a tester can't sign in to a Sign in with Claude app**

This entry covers Sign in with Claude (beta), where an OAuth app made in the Claude Console lets users sign in with their Claude accounts. A new app begins in testing, a state in which only people on its **Test users** list can sign in.

**Symptom:** A colleague sees a message that the app is in testing, and your app receives `access_denied` when they return to it.

**Cause:** This is what happens to anyone missing from the list. Open the app's **Settings** tab and inspect **Test users**.

- *The address differs from the account's.* The entry has to match the Claude account's email address exactly. Capitalization is the one exception, so `Name@example.com` matches `name@example.com`. A plus suffix is not ignored: `name+test@example.com` and `name@example.com` are two different addresses.
- *The entry wasn't saved.* After you click **Add**, click **Save changes**.
- *The list is full.* It has room for 10 people at most, so remove someone before adding another tester.

**Symptom:** You removed a tester, yet a token that your app holds for that person still works.

**Cause:** Taking an address off the list doesn't guarantee that existing tokens stop at once. Tokens already issued to your app for that person might go on working until they expire.

Once the entry is right, have the tester sign in again. Claude's approval page should show your app's name, and the token response should contain an `id_token`.